A finance analyst wants to prepare for a software renewal in Claude Cowork. A colleague at another company told her to add the Operations plugin and use its /vendor-review skill, but her admin manages plugins and has not made it available yet. The vendor call is on Thursday, and she wonders whether she is stuck waiting.

She is not. The Operations plugin is optional for vendor negotiation prep in Claude Cowork, and she can skip that step. The plugin's /vendor-review skill comes pre-structured to compare contract versions and build leverage, but a plain prompt works without it. She places the current agreement, the renewal proposal, her usage export and comparable quotes in one working folder, then asks Cowork to summarize every material change as a redline table and write a one-page negotiation brief with leverage, likely pushback, three ranked asks and a walk-away line.